A developer working in a language without Anthropic SDK support, or one debugging a federation problem, can send the HTTP token-exchange request directly. Everyone else can leave the job to the SDK, which exchanges the identity provider's JWT for an Anthropic token and keeps refreshing it. The request belongs to Workload Identity Federation for the Claude API and goes to `POST /v1/oauth/token`, and the response that comes back conforms to RFC 6749 §5.1.